**Q: Which parts of our organization profile go stale? I'd hate to lose a bid over some paperwork nobody was watching.**

The grant-rfp-writer skill in Anthropic's Small Business plugin warns that expiring fields will silently disqualify a submission if nobody watches them. It names five:

- **SAM.gov registration** renews annually, and the skill says lapses are common.
- **State charity registrations** are annual, per state.
- **Insurance certificates** are annual.
- **The audit** must be the most recent one, which funders date-check.
- **Certifications** expire too: 8(a) has a nine-year term, and HUBZone requires recertification.

The skill advises putting each of these expiries on the calendar at least 60 days ahead.